Lena runs a small translation agency and has a script that loops over a list of stored file IDs, pulling each one down from the Claude API. Most of the loop works, but one ID fails with a 400 status, and she assumes she has mistyped her request.

Her script uses Download File, `GET /v1/files/{file_id}/content`, in the beta Files API. One error this endpoint can return is `file_not_downloadable`, which arrives with HTTP status 400. To see whether that is what happened, Lena should read the failed response's body and look at the field `error.details.error_code`. If it says `file_not_downloadable`, she can record that ID separately and let the loop continue.

A 400 does not prove this particular code, though. The same status also covers `cmek_key_disabled`, `cmek_key_network_blocked`, `claude_code_key_creator_not_member` and `organization_on_hold`, so the body is the thing to check.